A prompt engineer reading a desk_agent run from the latency cookbook in Anthropic's claude-cookbooks repository finds a claim where an empty, parked car was hit by another car. She is unsure how that loss should be classified and which deductible to take off.

Step 9.3 of the fictional Acme Insurance manual, "Which coverage responds", has the desk assistant classify the cause of loss under 1.1 or 1.2 of the manual. It settles her case outright: a parked vehicle struck by another vehicle is Collision. If the policy does not carry the coverage that responds, the verdict is DENY, so a policy without Collision would be denied for this loss. When the coverage is present, the deductible subtracted later, in step 9.6, is the deductible of the coverage that responds, which here means the Collision deductible.